**`/claude-api prompt-audit`**

`/claude-api prompt-audit` finds instructions written for older models. That description comes from the `single-agent-loop` skill in Anthropic's single-agent-loop-kit repository, which moves a system of routers and specialist subagents toward one agent loop in measured stages. The command belongs to a group of six that the skill's steps hand work to when a command does the job better than the step files would.

```
/claude-api prompt-audit
```